**What a session leaves behind in Claude Managed Agents**

Two kinds of resource matter when you first build on Claude Managed Agents. The agent is a configuration that you create once and reuse: it is versioned, and it holds the model, system prompt, tools, MCP servers and skills. The session is what you start, with a reference to the agent's ID, in order to run tasks. The feature is in beta, and working with agent configurations requires the beta header `managed-agents-2026-04-01`.

Sessions hold state. A session's transcript remains in place until you remove it, so the lifetime of a transcript is set by your own deletion. A team that starts a session for each nightly build report, for example, accumulates a transcript per night for as long as nobody deletes them.

This persistence is part of the product's data handling terms, which also set out its position on zero data retention, abbreviated ZDR. Managed Agents is not eligible for ZDR. One case is excepted, and it has two conditions that go together: the Managed Agents setup is self-hosted, and it falls under Legacy ZDR. Meeting only one of the two conditions doesn't match the exception.

The terms aren't limited to the sessions endpoint. Their scope is three endpoints:

- `/v1/agents`
- `/v1/sessions`
- `/v1/environments`

On all three, the ZDR position above applies, as does the product's ineligibility for HIPAA. A developer who only creates or updates agents through `/v1/agents` is therefore working under the same terms as one who runs sessions through `/v1/sessions`.